**Q: Just confirming before I wire this up: a fast-mode call to Zoom Scribe only strictly needs the file plus a config, and things like language or diarization go inside that config?**

That's right. Fast mode is Zoom Scribe's synchronous option, called with `POST /transcribe`, and the Scribe skill in the partner-built Zoom plugin (`anthropics/knowledge-work-plugins`) lists two required parts for the request: `file` and `config`. Both settings you mention appear among the config options that the skill calls common. That list has seven entries: `language`, `word_time_offsets`, `channel_separation`, `timestamps`, `output_format`, `profanity_filter` and `diarization`.